**Q: Am I right that a role permission on a whole connector can say something about the authentication method, and not only about tool use? I'm reading these through Anthropic's Terraform provider.**

You are. In the `anthropic_beta_rbac_role_permissions` data source of the public beta `anthropics/anthropic` provider, grants whose resource is `connector` or `all_connectors` carry one of three kinds of `action`:

- a tool-access action, `use` or `always_allow`
- the scope action, `grant`
- an authentication-method action, `interactive` or `managed`

The narrower connector resources have smaller vocabularies. A `connector_tool` grant carries a tool-access action, and a `connector_scope` grant carries `grant`, meaning the role may receive the named OAuth scope when tokens are minted for the connector. The authentication-method actions are documented for `connector` and `all_connectors` grants.